Dmitri's pull request to anthropics/anthropic-sdk-csharp adds a feature that can be turned off, and along the way it fixes a bug. Before asking for review, he wants to know what about these changes will be called out.

The repository's REVIEW.md lists three relevant items to report as Important, as well as functional bugs:

- A behavior change that still applies with the pull request's feature switched off.
- A behavior change with no test that fails before it and passes after.
- A fix made to one copy of logic that exists more than once.

Dmitri works through them in order. He switches the feature off and confirms that nothing behaves differently. For each behavior change he includes a test that fails on the old code and passes on the new. Then he searches for other copies of the logic he fixed and fixes those too.